A per-session lock and an in-memory record of delivered sessions back up the single-use route signature in the Linear × Claude Managed Agents bridge quickstart (`managed-agents/linear`). The bridge takes the lock right after it verifies `linear_route_sig`, the HMAC kept in session metadata. Two facts make these local guards necessary: the remote delete of `linear_route_sig` can fail, and two idle events for the same session carry different event ids, so deduplicating on event id would not catch them.